A Claude user may open a new chat and notice that a linked service, such as a calendar, is switched off although nothing has been changed in that chat yet. One cause is an earlier conversation outside a project, where the user stopped Claude from using the service. In that setting the off state carries into new chats and lasts until it's reversed. The control responsible is the connector's toggle, found under **+** in the message box.